"Deploy my changes to the sandbox and run the tests" is a complete request as written, with no slash command needed. So are plain-language prompts asking for an Apex service class that handles Account territory assignments, or for a custom object called Project__c with Name, Status, Due Date and Owner fields. All three are example prompts from the Claude marketplace listing for Salesforce Development, a plugin whose users describe what they want built in natural language.